Two sisters compare accounts over dinner. One pays for her own subscription, the other works at a large company with an organization-wide contract, and they want to know who can get a feature that was just labeled new. The feature is Claude Duet, and Anthropic's pricing page gives different answers by plan. It is included on Pro, Max, Ultra and Team. On Enterprise (self-serve) and Enterprise (sales-assisted) it is in private beta. Free doesn't have it.

The sister on Pro has a Yes in her column, while the one on Enterprise has only the private beta status. A footnote limits both answers: Claude Duet availability depends on the billing country. Because the sisters are billed in different countries, each has to consider her country as well as her plan.